# Worked example: counting a Core Maintainer vote on an MCP SEP

The Core Maintainers of the Model Context Protocol (MCP) decide on a Specification Enhancement Proposal (SEP), a design document for a protocol or process change, by recorded vote. The numbers below are hypothetical.

**Setup.** After the presentation, the sponsor (the maintainer acting for the sponsoring group) opens the vote and links its record from the SEP's pull request. The record lists the eligible voters and the revision under vote. Suppose it lists 10 voters. That list includes every current Core Maintainer, Lead Maintainers among them, and leaves out emeritus members. More than half of 10 is 6.

| In favor | Against | Abstaining or absent | Outcome |
| - | - | - | - |
| 6 | 2 | 2 | `accepted` |
| 3 | 6 | 1 | `rejected` |
| 5 | 1 | 4 | back to `draft` |
| 5 | 5 | 0 | back to `draft` |

In the third row, 5 of 6 cast votes favor the SEP, yet it falls short, because abstentions and absences add nothing to the votes in favor. For the same reason, winning most of the maintainers present at a meeting does not settle the matter by itself. A SEP that meets neither threshold returns to `draft` for revision or later review. A rejected one can be revised on the feedback and resubmitted.

**Timing.** Six favorable votes on day two do not end the vote, which runs for all seven calendar days. It has to conclude before the release cycle's soft freeze date, and a vote that cannot finish before the review window closes moves to the next window.

**A change on day four.** If the proposal is materially altered while voting is open, it goes back to review, and the votes cast for the earlier revision are not carried over.